**Who does what: policy-diff compared with the work it passes on**

In Anthropic's claude-for-legal repository on GitHub, the regulatory-legal plugin's policy-diff skill (`/regulatory-legal:policy-diff`) finds which of a user's policies a regulatory change touches. It also measures the gap between what the regulation now requires and what each policy says. Several neighboring jobs are assigned elsewhere.

| Job | Handled by |
|---|---|
| Identifying which policies need updating | policy-diff |
| Drafting the policy updates | policy-drafting, or a human |
| Tracking Partial and Full gaps | gap-surfacer |
| Receiving the flag on regulatory text that could be read two ways | counsel |

**Drafting.** The skill says what needs to change and aims to be specific about it, preferring "add a paragraph on X" to "update the policy." It stops short of writing the revised text. That task goes to policy-drafting or to a person.

**Tracking.** A Partial gap is one where the policy covers some of a requirement, and a Full gap is one where the policy contradicts the requirement or doesn't address it. Policy-diff hands both kinds to the gap-surfacer skill, which receives every one of them as a tracked item with an owner and a deadline attached.

**Interpretation.** Ambiguous regulatory text gets no definitive reading from policy-diff. When a regulation supports two readings, the skill directs Claude to state that the text is ambiguous and to flag it for counsel.

This allocation matches the plugin's README, which describes every output as a draft for attorney review and not a legal conclusion.